**Q: I supervise a clinic. Am I right that Claude for Legal covers both ends of the semester, students arriving and students leaving?**

Yes. In the `legal-clinic` plugin of Anthropic's Claude for Legal, Student Ramp (`/legal-clinic:ramp`) handles semester onboarding, with clinic procedures, a tool walkthrough and practice exercises. Semester Handoff (`/legal-clinic:semester-handoff`) is its mirror: it produces case handoff memos at the end of the semester. There is also an agent aimed at you as the professor. Supervisor Review Queue (`/legal-clinic:supervisor-review-queue`) is the professor's review queue, and it applies when formal review supervision is configured. The handoff memos, like other outputs of these plugins, are drafts for attorney review.